`claude_code_approvals_org_policy_updated` is a Claude Compliance API activity, listed by `GET /v1/compliance/activities`. It records that an admin changed the organization policy setting of Claude Approvals for one GitHub organization. The change concerns either whether that organization's policy applies or which repository holds the policy. The boolean `enabled` says whether the policy applies after the update. The number `github_account_id` is the numeric GitHub ID of the GitHub organization that the policy applies to.